Over the school holidays, a district's IT developer paused the scheduled job that drafts attendance digests. Weeks later she edits its prompt file, and `ant apply` exits with `refusing to apply`. That command (`ant` CLI 1.30.0 or later) syncs Claude API resources from files, and the scheduled job is a deployment. Pausing or unpausing a deployment counts as an edit made outside the files, which blocks the plan. An automatic pause after a failed run counts too.

Running `ant apply --force` clears the refusal, with two cautions. First, confirm that nobody made other changes, since the flag overwrites those along with the rest. Second, `--force` doesn't unpause anything: her new prompt is applied, but the digest deployment remains paused.